**Q: Our Claude API calls feel slow. Can I just drop `max_tokens` until the latency looks good?**

That treats a safety stop as a dial. `max_tokens` is a limit the Claude API enforces on a single response from outside the model. The model can't see it, so it can't pace its reply to fit. When the stop fires, it costs you an answer.

You may see `max_tokens` suggested as an output limit for reducing latency. Even then, use it only as a backstop: set it above what healthy tasks need. A stop set at that level rarely moves your median or 90th-percentile time, so judge it on the worst case. Before choosing a value, count how many recorded tasks it would have ended and how many of those were answered correctly.